**Looked at "Model IDs and versioning" hoping to see when my Claude model gets retired. Shouldn't versioning cover that?**

Retirement has its own page. These two Claude Platform references split the subject between them.

"Model IDs and versioning" (https://platform.claude.com/docs/en/about-claude/models/model-ids-and-versions) deals with naming: how model IDs, aliases and pinned snapshots work. Use it when the question concerns a string such as `claude-opus-5`, the Claude API ID for Claude Opus 5.

"Model deprecations" (https://platform.claude.com/docs/en/about-claude/model-deprecations) deals with lifespan, giving the lifecycle status and retirement commitments for every Claude model. That is the one you want. If your model is Claude Opus 5, its status is Active (legacy) and it retires not sooner than July 24, 2027.